**`/context`, `/compact` and `/btw` in Claude Code**

`/context` shows what is filling the context window of a Claude Code session. `/compact` summarizes the conversation in order to free space in that window. Both are useful once a conversation gets long: the first inspects, the second reduces. `/btw` serves a related purpose, letting you ask a side question that does not add to the conversation history.